Warp, an agentic development environment built on an open-source terminal, can spawn Claude Code as a sub-agent to do parallel work across a codebase. A second link between the two products is Warp's code review feature. With it, users send their comments directly to Claude Code in the terminal.